A Console Admin API key is one of three credentials that work with the workspace endpoints of the Claude Platform Admin API. The second is an access token with the `org:admin` scope. The third is a personal or service account key scoped to the organization, which has the permissions of its user or service account and no more. Keys scoped to a single workspace don't work. On Claude Platform on AWS and Claude Models on Google Cloud (Anthropic managed), calls use that platform's base URL and credentials instead.